Picking up exactly where the last run stopped, without fetching pages that were already drained, is possible on the Compliance API Activity Feed of Claude Platform. The client writes a value from one response to storage that outlasts the run, then supplies it on the next request. That value is a cursor, an opaque string that client code must not parse. The approach gives the shortest delay between an activity occurring and the pipeline ingesting it, and its prerequisite is somewhere durable to hold the cursor. It is known as cursor-driven incremental reading.